**Two Console controls vanished for me but not for our admin**

*She sees **EFS eligible** and **Encryption keys** in the Claude Console. I see neither. Is it a permissions thing?*

Check your role first, because both Enterprise Frontier Safeguards (EFS) controls call for the Organization Admin role. Each has one more condition:

- **EFS eligible** needs your organization to have accepted the EFS terms. If the role and the terms are both in place and it's still absent, ask your Anthropic account team.
- **Encryption keys** needs **Organization** selected on the **Data retention** page. If it hasn't appeared a day after you got access to EFS, ask your account team or [contact support](https://support.claude.com/en/articles/9015913-how-to-get-support).